The head of an analysis team at a government agency wonders whether his troubles are unusual. His staff rarely reach strategic work, and every report means stitching records together by hand. Anthropic's case study on Athena Intelligence, a startup building on Claude, describes these as problems shared by Athena's customers across regulated industries. Analysts spend the bulk of their time on repetitive, low-value tasks instead of strategic analysis. Enterprise data lives across dozens of systems, so synthesizing it takes enormous manual effort. That data is rarely clean: poorly documented systems, legacy formats and conflicting sources are the norm. On top of this, regulated industries demand accuracy, transparency and auditability at every step, and traditional enterprise AI deployments take 6–12 months to go live.